A team behind a recipe-planning chatbot has Claude keep each chat on the server between turns. Their HTTP wrapper has one function for opening a chat and another for follow-up messages, and a reviewer spots that only the opening function sets the beta header.

The feature in use is message threads on the Claude Messages API, in which later requests send only new messages. It is in beta, and its header is required on every request of a thread, the follow-ups as much as the first:

```
anthropic-beta: message-threads-2026-08-12
```

The fix is to move the header into code that both functions share. It then goes out with the create request (`"thread": {"type": "create"}`), with each continue request (`"type": "continue"`), and with any replay, which is a new create request sent when the API can no longer continue the stored conversation.